**log-leave (employment-legal plugin)**

`log-leave` is a skill in the employment-legal plugin, also titled the Employment Counsel plugin, in Anthropic's claude-for-legal GitHub repository. It adds a new leave to the leave register, a YAML file of employee leave entries, and records only the minimum information needed to start tracking deadlines. The skill is meant for the moment an employee goes on leave and the user wants the leave tracker to watch three clocks from day one: designation, certification and exhaustion.